**Our vendor gave us their OrganizationId for an EFS bucket. `UserProfileId` defaults to empty, so I can skip it, right?**

No. When the bucket serves one customer of a company that offers Claude to its own customers, do not deploy without it. In the Enterprise Frontier Safeguards (EFS) CloudFormation template for a customer-held S3 bucket, the `HasUserProfileId` condition chooses the external ID that the IAM roles demand:

- With a value: `anthropic-efs:${OrganizationId}:${UserProfileId}`
- Left empty: `anthropic-efs:${OrganizationId}`

The first form makes the roles accept only the calls that Anthropic makes for you. The second makes them accept calls for the whole organization, which can include your vendor's other customers. Ask the vendor for your user profile ID, which starts with `uprof_`. Changing it after "Test setup" has passed cuts off Anthropic's access to that bucket.